**How much price history does the LSEG plugin's FX carry command pull, and what does it look at?**

For historical spot context, the `/analyze-fx-carry` command in the LSEG Financial Analytics Plugin (anthropics/financial-services) tells Claude to call `tscc_historical_pricing_summaries` for the currency pair's RIC, the identifier that this tool takes for the pair. Two parameters are specified:

```
interval: "P1D"
tenor: "1Y"
```

With that one-year history in hand, Claude is told to assess three things: the 52-week range, where the pair currently sits within that range, and the direction of the trend. This is the sixth step of the workflow, just before the report is written.